**My manager heard about Claude Mythos and asked whether it's sold through Google Cloud at all. What do I tell her?**

Tell her it's offered, with limited availability. Claude Models on Google Cloud (Anthropic managed), the Claude API run by Anthropic and reached through a Google Cloud project, lists three Mythos versions:

- Claude Mythos 5.2, ID `claude-mythos-5-2`
- Claude Mythos 5.1, ID `claude-mythos-5-1`
- Claude Mythos 5, ID `claude-mythos-5`

All three carry the limited availability label, so don't plan around one until you know that your Anthropic organization has access to it. The label links to a support article at `https://support.claude.com/articles/14604842`. A request naming any model that your organization lacks access to returns a 404 `not_found_error`.